**Does the SubagentStart hook give me `agent_transcript_path` the way SubagentStop does? I figured the two inputs mirrored each other.**

They don't mirror each other. In the Python Agent SDK, `SubagentStartHookInput`, the input for `SubagentStart` hook events, adds only three fields to `BaseHookInput`, the fields common to all hook inputs:

```python
class SubagentStartHookInput(BaseHookInput):
    hook_event_name: Literal["SubagentStart"]
    agent_id: str
    agent_type: str
```

`hook_event_name` is always `"SubagentStart"`, `agent_id` is the subagent's unique identifier, and `agent_type` is the type of the subagent. The `agent_transcript_path` field belongs to `SubagentStopHookInput`. At start you still have the inherited base fields, including `session_id`, `cwd` and `transcript_path`, which is the path to the session transcript file.